**Workshop handout: get `ant` running before the session starts**

Everyone attending the Claude API workshop needs `ant`, the command-line client for the Claude API, installed and signed in. Find the paragraph that matches your laptop.

*Mac with Homebrew.* Install from Anthropic's tap:

```bash
brew install anthropics/tap/ant
```

*Linux, or a Mac without Homebrew.* Fetch and run the install script. If you installed with this script earlier, run the same line again, because repeating it is how a curl installation gets updated.

```bash
curl -fsSL https://platform.claude.com/install/ant.sh | sh
```

*Windows.* Open Windows Subsystem for Linux (WSL) and use the curl line above. Plan where you will write your exercise code: if you sign in with `ant` inside WSL, run that code inside WSL too, so that it finds your sign-in.

*Anyone who prefers building from source.* This route requires Go 1.26.11 or later.

```bash
go install github.com/anthropics/anthropic-cli/v2/cmd/ant@latest
export PATH="$PATH:$(go env GOPATH)/bin"
```

The binary lands in `$(go env GOPATH)/bin`. The `export` line is needed only when that directory is not yet on your `PATH`.

*Everyone.* Confirm the installation, then sign in:

```bash
ant --version
ant auth login
```

The second command opens your browser for an OAuth flow against the Claude Console. The credentials that come out of that flow are stored on your own machine, and `ant` uses them when it calls the Claude API during the exercises.